HCLSoftware became an Anthropic independent software vendor (ISV) partner as part of the Anthropic–HCLTech partnership announced on October 21, 2026. It was to embed Claude in select products in four areas: cybersecurity, automation, business process applications, and application development. This was one of three places where HCLTech was bringing Claude into its business.